A platform engineer is evaluating an AI reviewer for her team and has three practical questions: what it reports, how much noise it adds to a pull request, and where it can run.

For the Pull Request Review Crew in Claude Quickstarts (anthropics/claude-quickstarts), a crew of agents built on the Claude Agent SDK, the answers are short. The crew gives each change a risk rating. It leaves a single comment, and that comment contains its fixes. It runs either in GitHub Actions or from the command line, so she could try it in a terminal and also place it in her repository's workflows. Any fix in the comment has had to pass the failing test that proved the finding.